**Access granted, tokens still blocked**

An organization can be on the Enterprise plan, sit in a supported region, and have MCP tunnel access from its Anthropic account team, yet its Owner still fails to create a connect token or setup token. One organization requirement explains that outcome: the tokens of a Claude Enterprise MCP tunnel can be created only while API key creation is turned on.